Hitting the iteration limit and having an inapplicable rubric are different ways for an outcome to end in Claude Managed Agents (beta), although the session reaches `idle` either way. In the first case, a single acknowledgment turn follows and nothing is evaluated again. In the second, the rubric does not apply to the deliverables, for instance because it contradicts the description. The `span.outcome_evaluation_end` event labels the first case with `result` `max_iterations_reached` and the second with `failed`.